**Do the Mythos models ever return a refusal? A colleague says Mythos has no classifiers at all.**

Your colleague is describing one version. Claude Mythos 5 (`claude-mythos-5`), which succeeded the invitation-only `claude-mythos-preview`, ran no safety classifiers, so `stop_reason: "refusal"` does not occur on it.

Its successor behaves differently. Claude Mythos 5.1 (`claude-mythos-5-1`), offered only to verified organizations, runs safeguards that depend on the access program your organization is in. Code that calls it must handle `stop_reason: "refusal"` in the response. If you are porting an integration written for Claude Mythos 5, add that branch as part of the move, because the old code never had occasion to see the value.